**Changing a marketplace default did not affect one plugin**

If you update a marketplace's default installation setting in Claude Enterprise and one organization-owned plugin keeps its old value, that plugin probably has its own organization-wide setting, which takes precedence over the default. Remove that setting and the plugin follows the marketplace again. With neither its own setting nor a marketplace default, the value is `not_available`. The Plugins API shows the resolved result in `organization_installation_preference`, and it marks a value taken from the marketplace with `organization_installation_preference_inherited: true`.